**Certificate limit for `anthropic_beta_tunnel_certificate`**

`anthropic_beta_tunnel_certificate`, the Anthropic Terraform provider's resource for a CA certificate attached to a tunnel, is subject to a per-tunnel limit. A tunnel holds at most two certificates that are not archived. The limit is stated only for unarchived certificates, meaning those still in the tunnel's trusted set. Room for two exists so that one certificate can replace the other without a gap.